**Identifying a federation rule from its JSON**

A Claude API response that carries `applies_to_all_workspaces`, `workspace_ids`, `workspace_id`, `token_lifetime_seconds`, `oauth_scope`, `attributes`, `target`, `match`, `issuer_name`, `issuer_id`, `description`, `name` and `id` describes a workload identity federation rule. An excerpt looks like this:

```json
{
  "id": "fdrl_01SDCCSbTxrXDpWc1phhtcfK",
  "name": "prod-deploy-pipeline",
  "applies_to_all_workspaces": true,
  "type": "federation_rule"
}
```

The `type` value `"federation_rule"` labels the object. It is what Get Federation Rule, `GET /v1/organizations/federation_rules/{federation_rule_id}`, sends back to a caller holding an `org:admin` OAuth access token.